A weather-station monitoring script written by Henrik produces a chart image and a short summary each time Claude calls it. So far he has returned only the summary, assuming a tool's output could only be plain text.

The `tool_result` content block in the Claude Messages API is more flexible. It has a `tool_use_id` matching `^[a-zA-Z0-9_-]+$`, optional `cache_control`, and optional `content`. That `content` is either a string or an array of blocks, which may be text, image, `search_result`, document, `tool_reference` or `browser_state` blocks.

```json
{
  "type": "tool_result",
  "tool_use_id": "call_12",
  "content": [
    {"type": "text", "text": "Wind peaked overnight."},
    {"type": "image", "source": {"type": "base64", "media_type": "image/png", "data": "<base64 bytes>"}}
  ]
}
```

With the array form, Henrik sends the chart and the summary together. A plain string remains valid when a call returns only text.